**Which tools execute and which handle Applets**

Execution is covered by two tools, `run_action` and `run_query`, whose names match the Claude marketplace listing's claim that Claude can run actions and query data. Work on Applets is covered by four others: `search_applets`, `get_applet`, `create_applet` and `enable_applet`. These six are among the 14 tools that belong to the IFTTT integration for Claude.